The Saily MCP (Model Context Protocol) server gives AI agents access to Saily, an eSIM store that sells mobile data plans for travel. Saily's Claude marketplace listing names three things an agent can do with it. An agent can browse the available plans by country, it can compare their prices and data allowances, and it can help the user purchase an eSIM.